The "⋮" button on the web version of Claude (claude.ai) opens the "Rename" and "Delete" options for one conversation. On consumer products such as Claude Free and Claude Pro, a user finds the conversation in the left sidebar or in recent chats at claude.ai/recents, which shows the full chat history. Hovering over the conversation and clicking "⋮" on its right side brings up both choices. Choosing "Delete" leads to a confirmation prompt, where the user clicks "Delete" a second time.